# A conversation about missing searches at `low` effort

**Priya:** Our assistant has a search tool, yet it described a build tool from memory. We run Claude Fable 5.1 at `low` effort.

**Tomas:** That fits. At `low`, Claude Fable 5.1 calls search and retrieval tools less often than Claude Fable 5 and relies on memory more.

**Priya:** Do we have to raise effort for the entire conversation?

**Tomas:** No. Effort can change mid-conversation, so in some cases the simplest fix is raising it only for the affected turns. In other cases a nudge toward verification helps. Anthropic's version goes in the system prompt:

```text
When a query centers on a name you do not confidently recognize, or recognize from a fast-moving area like AI models and developer tools where the landscape shifts within months, the name itself is the thing to verify: search before answering, and include the name as the user wrote it in at least one query alongside any reformulations. This holds even when you have some background on it — partial background is exactly what makes an out-of-date answer sound authoritative, so familiarity is not a reason to skip the search.
```

**Priya:** The model did recognize the build tool, though. Does the nudge cover that?

**Tomas:** It covers two groups. One is names the model can't confidently place. The other is names it does recognize from areas that change within months, and developer tools are listed there.

**Priya:** Why search for something familiar?

**Tomas:** Recognizing a name isn't knowing its current state. The prompt explains that partial background is the thing that makes a stale answer sound trustworthy.

**Priya:** Can it still rephrase the query?

**Tomas:** Yes, provided at least one query carries the name exactly as the user typed it.